"Test agents on the team's work" is a practice described in Anthropic's guide "The AI investment firm." Under it, the team builds a test set for each core process, using its own real work as the material. The agent is then scored against either a human baseline or a desired output. The guide gives these scored tests the name evals.